A video-processing startup runs a Model Context Protocol (MCP) server whose transcoding tool takes a long time. Hannah, the lead developer, had used the protocol's experimental support for long-running work, and she cannot find it in the core of MCP specification revision 2026-07-28.

That revision moved experimental tasks out of the core protocol and into an official extension named `io.modelcontextprotocol/tasks` (SEP-2663). An extension is an optional addition beyond the core protocol. In the redesigned extension, the server decides when to return a task handle, a reference the client uses to follow the work, and it can do so for a client that declares the extension in the request's capabilities. Hannah's server checks whether a request declares `io.modelcontextprotocol/tasks` and then chooses whether to return a handle. The client follows up by polling with `tasks/get`.